**Q: Is veloVI's "latent time" something separate from pseudotime? I figured the two had nothing to do with each other.**

They are not separate. The veloVI reference in the scvi-tools skill, found in the bio-research plugin of Anthropic's knowledge-work-plugins repository, describes latent time as pseudotime from velocity, meaning that it is derived from the RNA velocity analysis. The workflow obtains it from the trained model `vae` with `vae.get_latent_time(n_samples=25)` and stores it in `adata.obs["veloVI_latent_time"]` on the AnnData object. It is then plotted on a UMAP with Scanpy, imported as `sc`, using the viridis colormap:

```python
import scanpy as sc

sc.pl.umap(adata, color="veloVI_latent_time", cmap="viridis")
```